`The block is bound to a different conversation` is the message of the 400 error that the Claude API returns on Claude Fable 5.2 and Claude Mythos 5.2 when a request fails the prefix check. That check tests whether the `system` prompt, the `tools`, or any earlier message ahead of a thinking block has changed since the block was produced. Editing earlier turns invalidates thinking blocks on these two models.